The `config` object in the Zoom plugin's Fast Mode Node Example holds the transcription settings that this Node.js proxy sends to Zoom Scribe. It has three fields. `language` is read from the incoming request body and falls back to `'en-US'` when the caller gives none. `word_time_offsets` is fixed at `true`, and `channel_separation` is fixed at `false`.

```js
const config = {
  language: req.body.language || 'en-US',
  word_time_offsets: true,
  channel_separation: false,
};
```